**Thinking on Opus and Sonnet models**

Thinking, the Claude Platform feature for reasoning before an answer, is supported by seven Opus models and four Sonnet models.

- Opus: `claude-opus-5-6`, `claude-opus-5-5`, `claude-opus-5`, `claude-opus-4-8`, `claude-opus-4-7`, `claude-opus-4-6`, `claude-opus-4-5-20251101`
- Sonnet: `claude-sonnet-5-6`, `claude-sonnet-5-5`, `claude-sonnet-5`, `claude-sonnet-4-6`

Among these eleven identifiers, only `claude-opus-4-5-20251101` ends in a date suffix, and the others stop at the version number.